Closing the laptop lid is how most freelancers leave an invoicing assistant, often in the middle of a reply. On wake, half a payment reminder sits frozen on screen, and the app's workaround is to ask the agent the same question again.

That second request is unnecessary. The half-written text came from event deltas, the beta live previews in Claude Managed Agents, and deltas are not replayed after a stream drops. The response itself survives. Recovery takes two steps:

1. Reopen the stream, `GET /v1/sessions/{session_id}/events/stream`, adding `event_deltas[]` again to preview later replies.
2. List the event history with `GET /v1/sessions/{session_id}/events`.

The history includes any buffered events emitted during the disconnection, among them the `agent.message` that the preview was waiting for. Replace the frozen fragment with that event's content, which is the authoritative record.